A platform team manager oversees an internal web app that walks staff through requesting resources and starting pipelines. It takes several people to maintain, and it fails whenever a request does not fit the expected steps. He asks where an AI tool might help most.

Nick Benyo, a software engineer at Jamf, told Anthropic that structured workflows are the big untapped opportunity for Claude Cowork. He has worked with teams that have full React web apps dedicated to provisioning resources and spinning up pipelines, usually with an entire team building and maintaining them. He called these a natural fit for Cowork and a stronger case than Jamf's guided self-evaluation skill. His reason is that those React workflows are rigid and break when something goes wrong or a step does not apply, whereas "Cowork is adaptive by default."